Someone just getting started with Claude and someone with long experience as a builder can both find sessions tailored to their level, Anthropic says of its event for people who build with AI. The intended audience covers three groups: software developers, engineers and technical leaders. The event that Anthropic designed for these groups is Code with Claude.